**Some of Claude's earlier reasoning looks irrelevant now. Can I cherry-pick the useful thinking blocks and replay only those?**

Picking freely will fail. With preserved thinking on the Claude API, the signature of each `thinking` block records the thinking block before it, and a chain check verifies that link. The blocks you replay must be a contiguous window of the original sequence. Suppose the conversation produced blocks A, B, C, D and E. Sending C, D, E drops from the front and sending A, B, C drops from the back, so both respect the rule. Sending A, B, D, E removes a middle block, and sending A, C, B re-orders them. Even with the rest of the prefix intact, those two fail with kind `predecessor_missing` or `predecessor_reordered`.